So that replies feel continuous, a chess-coaching app writes "the previous move was explained by model X" into its system prompt, updating the name after each response. The app runs on Claude Fable 5.1 and sometimes downgrades to an older model.

That line breaks preserved thinking on the Claude API, where replayed `thinking` blocks are checked against the conversation before them. A model switch by itself never fails this prefix check, but a prompt keyed to the last responder is a re-rendered prompt that persists past the switch. A fallback banner does the same. Breaks triggered by a switch are reported as `system_rerendered`, `tool_set_changed`, `tool_schema_changed` or `predecessor_missing`.

Timing can mislead: on a downgrade, the edit is reported only on the next Claude Fable 5.1 turn. The fix is the same `system` and `tools` wherever one model checks another's blocks.